Earlier assistant turns in a Claude API conversation may be cached together with the reasoning content they contain, and that content then counts toward input tokens each time it is read from the cache. A developer has no way to target it on its own, though: it gets cached only in company with other content from the conversation. These are thinking blocks, which `cache_control` is unable to cache directly.